# Questions from teams moving from Claude in Slack to Claude Tag

Claude in Slack switched over to the Claude Tag experience on August 3, 2026. Claude Tag is available in beta on Team and Enterprise plans.

**Is Claude Tag a different place to work?**
No. It is the next generation of Claude in Slack and lives in the same place, so the ways of working that your team already knows continue to apply.

**What can Claude do that it couldn't before?**
Four abilities are new. Claude remembers context across days, it schedules its own follow-ups, it checks in proactively, and it acts under its own identity.

**Who moves the organization over?**
A Primary Owner or Owner opts the organization in. Those two roles are also the only ones that can set up Claude Tag's access and channels; someone with the Admin role can't.

**Who pays?**
The answer depends on where the conversation happens. When someone tags Claude in a channel, the organization gets the bill. When someone sends Claude a direct message, the cost goes to that person's own Claude account.

**What happens to conversations if we remove it later?**
Disconnecting the integration or uninstalling the app leads to automatic deletion of the conversations from Claude within 30 days. The conversations in Slack are governed by your organization's Slack retention policies.